# Choosing between a tenant usage key and an organization's key

Claude for Government offers two kinds of key for reading usage and estimated cost from the Analytics API. The right one depends on how many organizations the report spans and how fine the detail must be.

**Several organizations in one tool: use a tenant usage key (beta).** These keys are meant for tenant administrators and for teams that need figures for several organizations in their own tools. A request can return one total for the tenant or a breakdown by organization.

**One organization only: use the Analytics API with that organization's key.**

**Figures by member: use an organization's key.** A tenant usage key doesn't return members' names, email addresses, or IDs. The member parameters `group_by[]=actor`, `actor_ids[]`, and `exclude_deleted_users` each produce a 400 error when sent with one.

**Figures by hour: use an organization's key.** A tenant usage key reads whole days. Its `starting_at`, and `ending_at` when sent, must be midnight UTC, and `time_bucket_width` must be omitted or set to `1d`.

**Today's figures: a tenant usage key won't supply them.** When a range includes today (in UTC), that day is left out. Yesterday becomes readable at 01:00 UTC today, and a range that covers it returns a 400 error before that time.

**What people wrote to Claude: outside a tenant usage key's reach.** It returns no conversation content, no files, and nothing that users type into Claude.

For example, a team comparing last month's cost across the tenant's organizations needs a tenant usage key, while someone asking which members of one organization used Claude most needs that organization's key.